**Data retention page: the entry point for an Organization Admin**

The Data retention page of the Claude Console (platform.claude.com/data-controls/retention) is where an Organization Admin begins connecting a Google Cloud bucket for Enterprise Frontier Safeguards (EFS, in beta). Select **Organization** at the top, then click **Connect storage**. Do this from the Anthropic organization whose workspaces will use the bucket. Contact your Anthropic account team if **Connect storage** is missing or unavailable, or if **Google Cloud Storage** is marked **Not available yet**.